The `CLAUDE.md` file in Anthropic's anthropics/anthropic-sdk-rust repository includes branch rules that every generated SDK repository shares. Pull requests target the repository's default branch, and in the public repository that branch is `main`. Anywhere else, contributors shouldn't assume the name. This command shows it:

```
gh repo view --json defaultBranchRef
```

The same rules tell contributors to rebase onto the current base before they ask for review, since a stale base appears as unrelated changed files.